Earlier comments on a launch ticket frequently contain context missing from the product requirements document (PRD). For that reason, ticket history is pulled whenever Jira or Linear is connected through MCP, the Model Context Protocol, during a launch review with Anthropic's claude-for-legal product-legal plugin. The ticket joins the PRD, any separate spec or design doc, any marketing plan, and the launch date (which informs urgency) as the inputs gathered by that plugin's launch-review skill.